To get a just-released Claude model working for an invoice-matching agent, a developer is adding it by hand to the settings of a server his company hosts. He plans to fill in the bare minimum and assumes the server will pick the right defaults for how hard the model works.

One field deserves an explicit value. On a self-hosted Claude Managed Agents server, a model entry in the settings can let the server use a model newer than its release, for example when an `anthropic` or `bedrock` server can't read the provider's model list. Whenever such an entry is added, set its `effort_default`, the default effort level for that model. Without it, the newer model can inherit an earlier model's default effort level.

He sets `effort_default` in the entry and restarts the servers, as a settings change requires.